**Recognizing an AWS request that Claude Tag couldn't sign**

Sometimes Agent Proxy, Claude Tag's signer for **AWS SigV4** custom connectors, is unable to sign a request to AWS. Read the reason text to find the cause. A connector holding an access key has the same causes and fixes as an AWS request that fails after a successful sign-in, so that troubleshooting entry covers both. This failure comes back as HTTP 502 with a reason that begins `injection failed ("<connection name>")`.